**Decision Guide for Contributors to Anthropic's k12-teacher-skills Repository**

These questions follow the Individual Contributor License Agreement v2.2, the agreement between an individual contributor and Anthropic, PBC, which owns and manages the k12-teacher-skills project. A "Contribution" in that agreement is an original work of authorship that you intentionally submit to Anthropic for inclusion in, or documentation of, its products.

**Did you create the work yourself?**
If you did not, Section 7 (Third-Party Work) gives you a route. You may submit the work to Anthropic separately from any Contribution, and when you do so:

1. Identify the complete details of where the work came from.
2. Identify the complete details of any license or other restriction on it of which you are personally aware. These include, but are not limited to, related patents, trademarks, and license agreements.
3. Mark the work conspicuously as "Submitted on behalf of a third-party: [named here]".

**Have you learned something that contradicts what you represented?**
Your representations in the agreement include being legally entitled to grant the license and being the original creator of each Contribution. When you become aware of facts or circumstances that would make such representations inaccurate in any respect, Section 8 (Notification) applies: you have agreed to tell Anthropic, PBC about them.

**Has someone asked you to support your Contribution?**
The choice is yours. Section 6 (Support and Warranties) says you are not expected to provide support except to the extent you desire to. You can help at no charge, you can charge a fee, or you can decline entirely.